**Is it fine if Claude's tool call goes into the summarized part and the tool's result stays in the turns I keep? Both still reach the model one way or another.**

No. In keep-tail compaction (beta on the Claude API, header `compact-2026-09-04`), you cut the history in two, summarize the older part and resend the newer part verbatim. A tool call and its result must sit on the same side of that cut.

Splitting them leaves the call open in the older part. When the messages of a compaction request end in an `assistant` turn whose tool call has no result yet, the API rejects the request. Move the cut earlier so that both the call and the result are kept, or later so that both are summarized.